**Q: We run Facebook and Instagram for a café. What can Windsor.ai for Local Business do on each one?**

The Windsor.ai for Local Business plugin for Claude has a skill for each, and both cover organic activity. The `facebook-organic` skill gives Page and post insights: views, reach, engagement, reactions, follows, and video and Reels plays. It also covers replying to comments, hiding them or unhiding them. The `instagram` skill gives account and post insights, such as reach, views, likes, saves, shares and follower growth. It covers comments too, and it publishes image, carousel, Reel and story posts. Both skills work through Windsor.ai.